IT staff and admins on Claude Enterprise accounts were the audience for a session-counting update that Anthropic posted to the Claude changelog on Nov 20, 2026. The update altered the rule that decides when a chat in Chat and Cowork unified is counted as a session, and it was described as a gradual rollout rather than a switch for all chats at once. The interface whose counting changed is the Claude Enterprise Analytics API.